Does deleting a stored key make it unrecoverable? A developer of a weather-alerts app asks this while ending a contract with a radar data vendor. The app's agents run on a self-hosted Claude Managed Agents server whose vault credentials keep their secrets in Azure Key Vault.

Not right away. The hosted service purges secrets when a vault or credential is archived, but a self-hosted server depends on how the secret manager treats deletions. If the manager keeps deleted secrets, the secret can remain after the credential is archived or deleted. Azure Key Vault and AWS Secrets Manager both work this way: a deleted secret can be recovered until its recovery period ends. The developer should therefore treat the vendor's key as still retrievable from Azure Key Vault for the length of that period.